**I always figured that rerunning an eval more times would settle the result. Now `/claude-api hillclimb` in Claude Code is telling me to add test cases instead. Why?**

Repeat runs don't always help, and the tool was updated to say so. Claude Code 2.1.359 (January 5, 2027) improved both `/claude-api hillclimb` and `build-eval` to suggest more test cases when repeat runs won't help. If you see that suggestion, widening the test set is the recommended move over running the same cases again.

That release added a second message to both: a warning that the reported gain may run high. Treat the improvement figure with that caution in mind, because the true gain may be smaller than the number shown.